A firmware auditing lab, verified for access to Anthropic's Claude Mythos models, has a Python scanner that sends disassembled code to Claude Mythos 5.1. The lead engineer wants the newer model and needs to know what to touch beyond one string.

After confirming that the organization has access to Claude Mythos 5.2, the engineer changes the Messages API model ID:

```python
model = "claude-mythos-5-1"  # Before
model = "claude-mythos-5-2"  # After
```

The scanner must also handle declined requests. When a response has `stop_reason: "refusal"`, the code reads `stop_details.category` before it looks at the response content. Next, the lab repeats its effort sweep, a comparison of results across `effort` levels, and records new baselines for cost and latency. Finally, someone reviews the system prompts, skills and other instructions being carried over, since they were written for earlier models.